**A single intranet page that books rooms**

Dana, a web developer at an insurance office, is adding an assistant to the intranet's help page using the Claude API. Employees will type requests like "Find a room for six people tomorrow at 2 p.m." The help page is the only place where Claude needs the room booking system. Nobody will book from the Claude app or from Claude Code.

Direct API calls fit her case. They are the right choice when only one app that you build with the Claude API needs your system. Dana's help page offers Claude a tool such as `book_room`, and the page itself books the room through the room booking API.

The limit is that direct API calls work only within that app. If staff later also want to book from chat in the Claude app, a remote MCP (Model Context Protocol) server becomes the right choice.